**Q: At Gumroad, does support just use Claude to sort bug reports before passing them to engineering?**

Sorting is only part of it. Sahil Lavingia, founder and CEO of the creator e-commerce platform Gumroad, said in Anthropic's case study: "Our customer support team uses Claude to triage and often fix issues, reducing the load on our engineering team." Triage here means assessing and sorting incoming issues, but Lavingia's point is that support staff often carried out the fix too. According to the case study, this enabled them to take on tasks that previously required engineering intervention, and since adopting Claude the support team has proactively improved the platform as well as addressing queries.